**What is Areta? I saw it in the Claude plugin marketplace and couldn't tell what it actually does.**

Areta is a plugin in the Claude marketplace, listed at claude.com/marketplace/plugins/areta under the tagline "Bring your real-life context to Claude." Its starting material is the conversations you capture with your wearable. According to the listing, Areta turns those captured conversations into memories that you can return to and build on. The plugin brings that context from your real life into Claude, so things said in conversations you had away from the chat can become part of what you work on with Claude.